Claude Sonnet 4.6 and later Sonnet models, Claude Opus 4.5 and later Opus models, and Claude Haiku 5.5 are the Opus, Sonnet and Haiku models on which the Claude API keeps thinking blocks from previous assistant turns by default. The rest of those families behave differently. On earlier Opus and Sonnet models, and on every Haiku model through Claude Haiku 4.5, the API strips the blocks automatically when they are passed back.